Priya builds internal tools for a furniture retailer and wants Claude, reached through Google Cloud's Vertex AI, to draft a product blurb. Her connection is set up in Python, and she wants to know the minimum she must send.

The function at the center of every request in the Anthropic Python SDK is `client.messages.create`, and it requires three parameters. `model` names the Claude model, `max_tokens` caps the length of the response, and `messages` carries the conversation history that Claude receives.

```python
from anthropic import AnthropicVertex

client = AnthropicVertex(region="global", project_id="your-project-id")

message = client.messages.create(
    model="claude-haiku-4-5@20251001",
    max_tokens=1000,
    messages=[
        {"role": "user", "content": "Write one sentence describing an oak bookshelf"}
    ]
)
```

Priya substitutes her own Google Cloud project ID. The value 1000 is a ceiling on the response and Claude does not try to reach it.